A platform engineer at a furniture marketplace finishes installing the outbound proxy for self-hosted Claude Managed Agents on Kubernetes. The first test fails with a `503` error, and so does every other request that an agent makes from a sandbox, whatever the host.

The proxy is the egress gateway, which puts real secrets into sandbox requests in place of placeholders. On Kubernetes it identifies each sandbox by the address of its pod, so that address has to arrive at the gateway unmodified.

When all requests return `503`, the probable cause is a cluster network that rewrites pod addresses. The `--masquerade-all` option of kube-proxy is one setting that does so. The engineer should look for such rewriting between sandbox pods and the gateway. A `403` points elsewhere: the gateway returns that status when the requested host isn't in `egress.allowed_hostnames`.